List versions of Anthropic's zero data retention (ZDR) eligibility list change over time: new ones appear and old ones can be retired. Neither event alters the marks that a Claude Platform company has already set on its end customers' user profiles. A mark is the entry in `policy_attestations` recording that an end customer was established as eligible for ZDR. Because existing marks stay as they are, the company doesn't need to send them again.